Dozens of places in a PHP fundraising dashboard for charities configure Claude tools with named constants, and the lead developer has budgeted a day to rewrite each one as a plain value before upgrading.

That rewrite is unnecessary. In v1 of the Claude API PHP SDK, the release that uses API version `2026-10-21`, `with()` and setters such as `withAllowedCallers()` still accept either an enum case or its value. Both of these lines remain valid:

```php
$tool = CodeExecutionTool20250825::with(allowedCallers: [AllowedCaller::DIRECT]);
$tool = CodeExecutionTool20250825::with(allowedCallers: [AllowedCaller::DIRECT->value]);
```

The difference appears on reading the property back. Earlier versions kept a case exactly as it was passed, whereas v1 keeps the case's value, which is what the property types already declare. The day is better spent on code that reads `$tool->allowedCallers` and compares it with a case: that comparison is now false without throwing, and should use `AllowedCaller::DIRECT->value`.